The internal-comms skill, Anthropic's example on its Agent Skills page for writing company communications, gives Claude a three-step procedure in its SKILL.md file. The excerpt below omits the file list under step 2.

```markdown
1. **Identify the communication type** from the request
2. **Load the appropriate guideline file** from the `examples/` directory:
3. **Follow the specific instructions** in that file for formatting, tone, and content gathering
```

The skill also covers the case where the communication type doesn't match any existing guideline. Claude is then told to ask for clarification or more context about the desired format.